**Q: Claude in Chrome can read the page fine, but the things it tries to do on the page aren't coming out right. I run a lot of extensions, if that matters.**

It can matter. Other extensions may interfere with webpage interaction, so disable any that might be doing so while you use Claude in Chrome.

Check your browser version too. When actions aren't working correctly, you should make sure you're on the latest version of Chrome.

The third fix is to refresh the page and start the task again. Together, these are the recommended steps for faulty actions: use the latest Chrome, disable interfering extensions, and refresh and restart the task.